Platform support for Claude structured outputs, the feature in which a JSON schema describes Claude's output, is stable in all seven listed places:

* Claude API
* Amazon Bedrock
* Amazon Bedrock (bedrock-runtime)
* Claude Platform on AWS
* Claude Models on Google Cloud (Anthropic managed)
* Claude Models on Google Cloud (Google managed)
* Microsoft Foundry

Some schema rules and limits depend on the model, as they differ on Claude 5.5 and earlier models.